**Stops that trigger a resumption token**

With Resumable Messages, a beta feature of the Claude API, the API can pause an assistant turn and return a resumption token when a response stops in one of these ways:

- It reaches `max_tokens`.
- It hits the server timeout.
- It stops with `pause_turn`.

The token lets a later request continue the turn from the point where it halted. These stops make a pause possible without promising one, and a short response might not get a token.